**Q: Am I right that when Claude Code's auto mode first launched, only Team plan users could try it?**

Yes. On launch day, March 24, 2026, auto mode (the Claude Code permissions mode in which Claude makes permission decisions for you) was available as a research preview on the Team plan. Anthropic said at the time that it would roll out to the Enterprise plan and to API users in the coming days, so those groups were planned but not included on the first day. As for models, Anthropic's launch announcement said auto mode worked with both Claude Sonnet 4.6 and Opus 4.6.